Triaging issues, reviewing code changes and approving expense reports share a shape: the user goes through a set of items one at a time. Such work benefits from controls for moving between items, buttons for acting on them, and state that carries over from one interaction to the next. A Model Context Protocol (MCP) server can offer all three inside the chat by returning an interactive HTML interface, which is what the MCP Apps extension provides.